A research assistant in a university lab is listing the helpers she thinks she must write for her automated data assistant: one to run shell commands, a few to open and change files, one to find files by name, one to search their contents, and two for the web.

Claude Managed Agents, Anthropic's hosted runtime for tool-using agents, offers a toolset that matches her list. A single entry of type `agent_toolset_20260401` provides eight tools: `bash`, `read`, `write`, `edit`, `glob`, `grep`, `web_fetch` and `web_search`. Anthropic handles tool execution and the sandbox. In Python she passes the entry in `tools` when calling `client.beta.agents.create`:

```python
tools=[{
    "type": "agent_toolset_20260401",
    "default_config": {
        "enabled": True,
        "permission_policy": {"type": "always_allow"},
    },
}]
```

Here `default_config` applies to all eight tools. If some are unnecessary, entries in a `configs` list override specific tools by name.